**`ENOSPC: no space left on device, mkdir` in Claude Code before v2.1.309**

Before v2.1.309, Claude Code printed only the operating system's error text when it couldn't create its temp directory because the volume was full or the disk quota was used up. One example:

```text
ENOSPC: no space left on device, mkdir '/tmp/claude-501'
```

The recovery steps match those for newer versions: free space on that volume, or set `CLAUDE_CODE_TMPDIR` to a directory you control and start Claude Code again.